**Policy edit first, detach second**

Imagine an organization whose policy makes customer-owned storage mandatory, and whose admin wants one Claude workspace off its Amazon S3 bucket. The admin must change that policy before calling the Admin API. The same holds when the policy insists that Anthropic Human Review be off. In either situation, a detach under Enterprise Frontier Safeguards (EFS, in beta) that sends `safeguards_storage` as `internal` and `human_review` as `enabled` is rejected for a workspace that keeps Sealed Safety Data, and the rejection carries `workspace_policy_violation`.